**Prior Auth Review sample skill: the steps after the initial checks**

The Prior Auth Review sample skill for Claude does two more things once it has finished its initial checks on a prior authorization request packet. It extracts clinical data in order to summarize the argument for medical necessity, and it confirms that all the required documentation is present. The initial checks that come earlier are meant to be verified by a human reviewer.